**Describing and marking each recorded click**

Every click in a workflow demonstration recorded for Claude should come with two additions, according to Anthropic's computer and browser use best-practices article of May 13, 2026. One is a description a person can read, which may be drawn from aria-labels, from text content, or from a quick call to Claude. The other is a visual marker placed on the screenshot where the click landed. In the article's sample, a `WorkflowStep` is first filled with `action="click"`, `selector`, `coordinates`, `url`, `description`, `timestamp` and `viewport_dimensions`. These lines of the `on_click` handler then add the marker:

```python
screenshot = capture_screenshot()
step.screenshot = annotate_with_circle(screenshot, event.client_x, event.client_y)
```